An online marketplace has grown into several languages: a PHP storefront, a Go search service, a Java order system and a Ruby admin panel. Each calls Claude, and the platform lead does not want four home-made routines for trying another model after a declined request.

Client-side fallback covers all four. It is SDK middleware, code that runs around each request, that retries a refused request on the next model in a list. Seven Claude SDKs include it: Python, TypeScript, C#, Go, Java, PHP, and Ruby.

Setup follows the same two steps in each: add the middleware to the client along with the fallback models, then call the beta Messages method. The feature is in beta and works only on the Messages API. Some behavior differs by language, so each team should confirm the middleware's name and options in its own SDK. In Python the class is `BetaRefusalFallbackMiddleware`.